**Research on Claude with custom connectors**

Research lets Claude deeply investigate a query by searching hundreds of internal and external sources. During the research process, Claude can invoke tools from connectors automatically, without further approval. When using Research with custom connectors, which link Claude to remote MCP servers, users should disable any tools that can take write actions in external applications, review Claude's approval request carefully to know which tools it may invoke, and be mindful of the impact of Claude sending a large number of requests to the connectors.